Kenji's pull request for a game's inventory system is in review. One colleague doubts the tests, and Kenji himself thinks the working code is more tangled than it should be. He wonders whether to tidy it now or later.

The README for Anthropic's PR Review Toolkit plugin (`pr-review-toolkit`) treats these as two stages. During PR review, it suggests using any of the plugin's agents for the specific concerns that are raised, then doing a targeted re-review after fixes. For the doubt about tests, Kenji can use pr-test-analyzer, the agent focused on test coverage, and run it again once he has fixed things.

The tidying comes afterwards. The README recommends code-simplifier after the code has passed review, to improve clarity and maintainability, and notes that this agent preserves functionality. One of its example requests is `"Simplify this code"`.